**Q: I've written plenty of agent prompts. For skills built on the single agent loop kit's template, I take it I skip the steps the model would handle unprompted?**

That's correct. The template in Anthropic's anthropics/single-agent-loop-kit repository says of its "How to do it" section: "Leave out anything the model would do without being told." What belongs there are the steps that are not obvious, listed in order, each accompanied by the reason behind it, along with the names of the tools to use. Before that section, directly under the skill's title, the body opens with one or two sentences describing what a good result looks like. A skill written this way states its target first and then gives the reasoned steps.